**Quick symptom-to-fix table for agents on Claude Fable 5.1, please.**

These are the agent behaviors you may see from Claude Fable 5.1 and the pattern for each:

| Symptom | Fix |
|---|---|
| One tool call per turn | Batch independent calls |
| Turn ends early, or it asks permission for work already requested | Have it finish the whole task |
| Unrequested fixes, extensions, or extra committed test files | Keep changes and tests to what the task asks for |
| Whole files rewritten for small changes | Prefer targeted edits |
| Lead agent idles while subagents run | Let the lead agent keep working |
| Detail missed in charts and dense images | Provide tools to crop and zoom |

Start with the row that matches what you actually observe.